**Seeing review cases across organizations in the Claude API**

Open and closed review cases both appear in the response to `GET /v1/compliance/review/cases` when the caller leaves `status` unset. The listing covers each organization that the calling API key can reach, and its default order puts the newest cases first. To read only one case, the caller adds its ID to the path: `GET /v1/compliance/review/cases/{case_id}`. In the Claude API's beta reference these two endpoints are List Review Cases and Get Review Case.